**The `groups` list on a Claude apps gateway upstream**

`groups` is a key that an administrator sets on an entry under `upstreams` in `gateway.yaml`, the configuration file of the Claude apps gateway. An upstream is a destination for inference. The list holds group names from the identity provider (IdP), and only developers who belong to one of them reach that upstream, whether on the first attempt or on failover. Defining one upstream per team, each with its own `groups`, directs every team to its own AWS account or Google Cloud project. Every gateway replica needs Claude Code v2.1.314 or later.